# Worked Example: Finding Engineering Bottlenecks at Zapier with Claude Cowork

Claude Cowork is Anthropic's product for agentic, non-technical knowledge work, in which Claude gets access to local files and completes tasks autonomously. Larisa Cavallaro, an AI Automation Engineer at Zapier, described to Anthropic how she used it to study her company's own operations.

**Setup.** Cavallaro connected Cowork to Zapier's employee org database, Slack channels, team documentation and Jira.

**Request.** She asked it to identify operational bottlenecks across engineering.

**Execution.** In one Cowork session, Claude ran 15 SQL queries that synthesized live data from six engineering systems: GitLab, Jira, Productboard, OpsLevel, Jellyfish and incident tracking. The data was centralized in a Databricks warehouse that, at the time of the interview, connected 11 source systems across Zapier.

**Result.** By her account, the output was an interactive dashboard with a quantified breakdown of inefficiencies. It showed team-by-team efficiency analyses, cross-functional friction points and hidden productivity drains that Zapier had not surfaced on its own. Cavallaro contrasted this with most AI chat tools, where a user would query Slack, then query Databricks, then stitch the results together manually. Cowork, she said, can do all of that in a single pass.

**Review.** Asked how far she trusts Cowork's output, Cavallaro said, "Trust is task-dependent." People relax the review loop for familiar work and keep it for novel or high-stakes work. She named vagueness about the output as the second mistake people make, after underestimating scope. In her experience, telling Claude exactly what you need to do with the result, and not only what to produce, returns something far more useful than expected.